**A session refused because its path is a link**

If a Claude Code session's repository path or session folder turns out to be a symbolic link, the session can be rejected outright. The only case left out of this rule is the checkout made by a `checkout` hook. This refusal is carried out by self-hosted runners, which took it on in version 2.1.325 on November 13, 2026.